A Claude Tag block entry, a Bundle rule that refuses requests to a host, can have exceptions elsewhere in the organization. In Anthropic-hosted environments, finding all of them means checking four things:

- Every Bundle's allow entries, including those for `*` and `*.example.com`
- Every Bundle's credentials
- Each channel's own Bundle, which must be viewed in claude.ai because the API can't read it
- Each channel's environment, which controls some requests that domain entries don't cover

The API in question is the Claude Tag API, in beta and available to Claude Enterprise organizations only.